**Q: Sonnet on Foundry: which versions can I compact with, and does the host matter?**

The host matters for one version only. On-demand compaction, the Messages API beta that lets your application request a summary block to replace earlier messages, is available for Claude Sonnet 5.6, Claude Sonnet 5.5 and Claude Sonnet 5 on Microsoft Foundry (hosted on Azure). Those three are also listed on Microsoft Foundry (hosted on Anthropic). Claude Sonnet 4.6 is the exception: of the two Foundry offerings, only the Anthropic-hosted one lists it. An Azure-hosted deployment that wants this feature on Sonnet should therefore use 5.6, 5.5 or 5. On either host, send the `compact-2026-09-04` beta header with the request.